**Q: My teammate says that if we swap Claude Fable 5.1 for Claude Fable 5.2, every response will come back 30% faster. Can I plan around that number?**

Not as a fixed figure. Anthropic's claim is that Claude Fable 5.2 generates output *up to* 30% faster than Claude Fable 5.1. The words "up to" make 30% the top of the claimed improvement, so it is not a promise for every response. The claim is about how fast output is generated, and its baseline is Claude Fable 5.1 specifically. It comes from Anthropic's own claude.com changelog entry announcing Claude Fable 5.2.